A runner in a Claude Code self-hosted environment (public beta on Team and Enterprise plans, off by default) is the long-lived program on your hosts that executes cloud sessions. Every connection that the runner and its sessions make is outbound. The runner polls `api.anthropic.com` over HTTPS for work, and it posts setup-progress and failure events over outbound HTTPS as well. Those polls also act as the runner's heartbeat. Anthropic needs no inbound path into your network.